A find-and-replace is about to go wrong at a tool-lending library. Its developer has learned that the lasting notes of her loans agent use a newer beta header, so she plans to swap that header into every request that mentions the notes, including the one that starts a run.

That last request should stay as it is. In Claude Managed Agents, the notes live in a memory store (public beta), a workspace-scoped collection of small text documents. Calls that manage the store use `agent-memory-2026-07-22` and return a 400 if `managed-agents-2026-04-01` is sent too. Attaching the store is different: it happens in the session's `resources[]` at session create time, so it is a session call and keeps `managed-agents-2026-04-01`. In Python the attach call looks like this:

```python
session = client.beta.sessions.create(
    agent=agent.id,
    environment_id=environment.id,
    resources=[{"type": "memory_store", "memory_store_id": store.id}],
)
```